**Best practices in the Zoom plugin's customer support co-browsing guide**

The customer support co-browsing guide, part of the partner-built Zoom plugin in anthropics/knowledge-work-plugins, names five best practices for deployments of the Zoom Cobrowse SDK, which lets support agents view and assist in a customer's browser in real time. In the guide's order they are clear privacy disclosure, selective masking, session logging, agent training and customer consent. Masking here means hiding sensitive customer fields from the agent during a session.